A self-hosted sandbox in Claude Managed Agents (beta) makes you the operator. You run the hosts for the worker, the program that carries out tool calls, and you handle their hardening, their network limits, and the environment key the worker authenticates with. Network reach follows your own network policy. File and GitHub repository mounting and the sandbox lifecycle are also yours to manage, whereas Anthropic manages both in a cloud environment.